**Q: I write thorough JSDoc above every handler. The MCP TypeScript SDK picks that up as the tool description, doesn't it?**

It doesn't. The Node/TypeScript guide in Anthropic's mcp-builder skill, covering v1 of `@modelcontextprotocol/sdk`, states that JSDoc comments are NOT automatically extracted, so the `description` field must be explicitly provided when you call `registerTool`. It goes in the config object, the method's second argument:

```typescript
{
  title: "Tool Display Name",
  description: "What the tool does",
  inputSchema: { param: z.string() },
  outputSchema: { result: z.string() }
}
```

Whatever you have written in JSDoc that should describe the tool needs to be written into that `description` string. The guide's list of fields to provide explicitly also includes `title`, `inputSchema` and `annotations`.